Fanning out is the term in Claude Managed Agents dynamic workflows (beta) for running many agents at the same time. A workflow, the program that the session's agent writes, does the fanning out. Each agent returns its result to the program, not to the agent that the session runs. The program can pass that result on to another agent, and it determines which agents run next and writes their prompts.